**What comes back after I register a tunnel CA certificate?**

I'm writing a parser for the Claude Admin API response and want the full shape.

**Answer:** `POST /v1/organizations/tunnels/{tunnel_id}/certificates` returns a `BetaOrganizationTunnelCertificate` object with seven fields. `type` is always `"tunnel_certificate"`, `id` identifies the certificate, and `tunnel_id` names the Tunnel it is registered against. The other four are `archived_at`, `created_at`, `expires_at` and `fingerprint`. A sample 200 response:

```json
{
  "id": "tcrt_01JmWq4ZxnBvR7tKpY2sLdH9",
  "archived_at": "2024-11-01T23:59:27.427722Z",
  "created_at": "2024-10-30T23:58:27.427722Z",
  "expires_at": "2024-10-30T23:58:27.427722Z",
  "fingerprint": "9f86d081884c7d659a2feaa0c55ad015a3bf4f1b2b0b822cd15d6c15b0f00a08",
  "tunnel_id": "tnl_01Hx9Kp2RtQvMn3sWbYdLcF8",
  "type": "tunnel_certificate"
}
```

The endpoint is in beta and deprecated, with removal after a migration window. `/v1/tunnels` on the Claude API is its replacement.